`"risk_level"` is the numeric field in the JSON object requested by Anthropic's risk-level content moderation prompt for the Claude API. The object also holds `"categories"`, the violated categories, and an optional `"explanation"` included only if the risk level is greater than 0. The prompt asks for ONLY the JSON object, with no markdown formatting or code fences. The Python example reads the parsed reply, `assessment`, as follows:

```python
risk_level = assessment["risk_level"]
violated_categories = assessment["categories"]
explanation = assessment.get("explanation")
```